`clear_thinking_20251015` is the identifier for thinking block clearing, which Anthropic added to context editing on the Claude API on October 28, 2025. It enabled automatic management of thinking blocks. Context editing, a set of strategies for automatically managing conversation context, had launched in beta on September 29, 2025 with support for clearing older tool results and calls.